**Registering and listing organization webhook endpoints**

*Q: I'm writing a TypeScript helper with the Anthropic SDK that registers a webhook endpoint for our organization and prints the current ones. What are the calls and their types?*

A: Both live on the beta resource `client.beta.organization.webhooks`:

```ts
const created = await client.beta.organization.webhooks.create({ ...params });
const endpoints = await client.beta.organization.webhooks.list({ ...params });
```

`create` sends POST /v1/organizations/webhooks, and `list` sends GET to the same URL. Watch the type names. Creation returns `BetaNewOrganizationWebhookEndpoint`, with "New" in it, which differs from the `BetaOrganizationWebhookEndpoint` that `retrieve` and `update` return. Listing returns `BetaOrganizationWebhookEndpointsPage`, ending in `Page` where the neighboring telemetry destinations list type ends in `PageCursor`.